**The excluded run in the 6-minute keep-alive figures**

Anthropic's 6-minute-pause figures for keep-alive requests, the calls that refresh the 5-minute prompt cache, rest on two Claude Sonnet 5.5 runs instead of three. In the omitted run, 2 of the session's 39 keep-alive requests timed out, and the cache expired before those two turns. The session wrote 214,000 tokens to the cache, where the other two runs wrote 80,000 to 85,000. Its cost ended 38% above the 1-hour session from the same run.